An IT help desk coordinator runs a triage channel where technicians post the day's request count each evening. To see the trend, she scrolls back and retypes the counts into a spreadsheet. Her team has no data warehouse connected to anything, so she assumes that asking for a chart in chat isn't open to her.

Claude Tag can draw this chart without a warehouse connection. It charts numbers that people posted in the channel, and request volume in a triage channel is one such case. She names the metric and the time period in her message: "@Claude chart the daily request counts posted in this channel over the last two weeks." The chart is built from what her technicians posted there.